A trader considering a hedge needs the cost of an option and a sense of how its value would respond to the market moving, volatility shifting and time passing.

Step four of `/analyze-option-vol`, a command in the LSEG Financial Analytics Plugin in Anthropic's anthropics/financial-services repository, supplies these figures. It calls the `option_value` tool with three inputs: the underlying, the strike and the expiry. From the result it extracts six values:

- premium, the option's price
- delta, sensitivity to the underlying's price
- gamma, the rate at which delta changes
- vega, sensitivity to volatility
- theta, sensitivity to the passage of time
- implied vol

Delta, gamma, vega and theta are the Greeks, and the command's final report includes a Greeks table. If the trader names no strike or expiry, the command defaults to ATM (at the money) and 3M (three months).